**Q: I've just opened the asset-comps skill and I'm trying to follow its phases. When does the research part start, and does every competitor get the same amount of attention?**

Phase 2, called Research, runs when the skill's state reads `current_phase == "research"`. In the asset-comps skill, part of Anthropic's anthropics/life-sciences GitHub repository, this phase gathers detailed information on each competitor, but the attention is deliberately uneven. Each competitor has a threat level, and that level sets the depth. Level 1 gets exhaustive coverage and Level 4 gets minimal coverage. Levels 1–2 are marketed and late-stage competitors, while Levels 3–4 are early-stage ones. Synthesis, which is Phase 3, comes afterward.